At a conference venue, a backend engineer's Minecraft bot starts but can't link up with the event, so the cloud agent has no way to reach it. In Agent Battle (anthropics/cwc-workshops), the bot connects outbound to the event server, and the Claude Managed Agent reaches the bot through that connection. Her error is `bot did not register with the relay`.

The `/cwc-setup` playbook gives Claude two checks. One is reading `/tmp/mc-bot.log` for lines marked `[relay]`. The other is confirming that the event server answers from her machine:

```bash
curl $EVENT_URL/api/config
```

If the event server turns out to be fine but WebSockets can't connect, the venue network may be blocking them. In that case the playbook says to escalate the issue to the facilitator.